A federation rule, identified by an ID beginning with `fdrl_`, maps tokens from a federation issuer to a service account and scopes on Claude Platform. The issuer is a registered OIDC identity provider, and the service account is the non-human identity that a Workload Identity Federation token acts as. You manage federation rules through Admin API endpoints that require an access token with the `org:admin` scope.